**Q: During nonprofit setup, Claude can't get to one of our tools. Who hooks it up, me or Claude?**

You do, if you follow the example in Claude Academy's tutorial "Claude for nonprofits in action: getting started." While Claude is learning where the organization keeps everything, there is one tool it can't reach yet, and the operations lead connects that tool herself. The work is divided this way: Claude asks a few quick rounds of questions, the user makes the missing connection, and Claude saves the map of where things live to memory.